**`save_plan_to_file`**

`save_plan_to_file` writes an extracted Claude Agent SDK plan-mode plan to a timestamped Markdown file and returns that file's `Path`. In the Claude Cookbook chief of staff notebook (September 2025), this Python helper names the file `plan_%Y%m%d_%H%M%S.md` and places it in `output_dir`, which defaults to `chief_of_staff_agent/plans` and is created with `mkdir(exist_ok=True)`.

```python
plans_dir = Path(output_dir)
plans_dir.mkdir(exist_ok=True)
timestamp = datetime.now().strftime("%Y%m%d_%H%M%S")
plan_file = plans_dir / f"plan_{timestamp}.md"
```